An architect has a personal Max plan for Claude, and her firm has a Team plan. On her laptop at home, the sidebar on the web shows one row for both old chats and artifacts. At the office the sidebar still says Artifacts, and so does the app on her phone. She asks a colleague why they don't match.

The difference comes from where Your library, the sidebar row that keeps chats and artifacts together, is offered. According to the Claude changelog entry of December 14, 2026, it is available on the individual Free, Pro, Max, and Ultra plans, on the web and Claude Desktop. Team and Enterprise plans keep the Artifacts row, which explains the office account. The mobile apps also keep the Artifacts row, which explains the phone. To see Your library, she uses her Max plan on the web or in Claude Desktop.